To name a Project from inside a Claude Code settings file, use the `attributionProject` settings key. Adding the related environment variable to an `env` block won't do it, since Claude Code (v2.1.305 or later) disregards that variable in all settings files and takes it only from the environment in which it was started. That launch-only variable is `CLAUDE_CODE_ATTRIBUTION_PROJECT`.